**Q: This one puzzles me. In the claude-for-manufacturing plugin, the supplier-caused flag has to carry a field for evidence against the finding even if there's nothing to put in it. Why bother sending an empty list?**

The reason is how the producing skill works. `root-cause-capa` produces ranked candidate causal chains with both supporting and contradicting evidence, and it never gives a single unqualified verdict. If only the supporting evidence crossed over to `supplier-quote-request`, that skill would receive a confident claim built from what was really a ranked hypothesis. The contract says this "is how a supplier gets accused on half the picture." So `evidence_against` is required even when empty. In the worked example it holds one entry:

```yaml
evidence_against:
  - "Spindle load telemetry rose across the run on both lots, which a material-only cause does not explain (historian-20260901.csv)."
```